**The `created_at[...]` filters on Bedrock List Sessions**

`created_at[gt]`, `created_at[gte]`, `created_at[lt]` and `created_at[lte]` are optional date-time query parameters of the beta List Sessions endpoint for Managed Agents on Amazon Bedrock (`GET /anthropic/v1/sessions`). Each compares against a session's creation time:

- `created_at[gt]` returns sessions created after the time (exclusive).
- `created_at[gte]` returns sessions created at or after the time (inclusive).
- `created_at[lt]` returns sessions created before the time (exclusive).
- `created_at[lte]` returns sessions created at or before the time (inclusive).

```http
GET /anthropic/v1/sessions?created_at[gte]=2026-03-15T10:00:00Z
```